**Exec form on Windows in Claude Code hooks**

Exec form, used by a Claude Code command hook when `args` is set, requires `command` on Windows to resolve to a real executable such as a `.exe`. The `.cmd` and `.bat` shims that npm, npx, eslint, and other tools install in `node_modules/.bin` aren't executables and can't be spawned without a shell. One fix is to invoke the underlying script with `node`, which works on every platform. The other is shell form, with `args` omitted, which can run a shim by name.

```json
{
  "type": "command",
  "command": "node",
  "args": ["${CLAUDE_PLUGIN_ROOT}/node_modules/eslint/bin/eslint.js"]
}
```